Three changes to an existing Claude Enterprise plugin each have their own Compliance API Activity Feed event. Uploading another version to the plugin produces `claude_plugin_updated`. A change in which version members are served, such as a rollback or promotion through the Plugins API, produces `claude_plugin_served_version_updated`. Removing a single plugin by itself, whether in claude.ai or with the Plugins API, produces `claude_plugin_deleted`.